`outputConfig(Class<T>)` in the Claude Java SDK validates the structured outputs schema derived from your class locally, before any request goes out. The check covers constraint keywords and rejects unsupported ones. It doesn't examine the values given to those keywords. A field annotated with Swagger's `@Schema` might therefore carry an unsupported `"format"` value, pass this check, and still cause an error when the Claude API validates the schema on receipt.